**Q: Claude Code saved a file from the web, and my Mac treats it as a download. A teammate with another account on the machine can't open it either. Why?**

Both effects come from one change in Claude Code 2.1.347 (December 14, 2026). It applies to files that Claude saves from connectors and from the web when you're signed in to Claude:

- On macOS and Linux, only you can read them.
- On macOS and Windows, the system marks them as downloaded.

A Mac gets both behaviors, which is what you ran into. Linux is listed only for the read restriction, and Windows only for the downloaded mark. The change was stated for people who are signed in to Claude.